A newly submitted MCP server for the Claude directory first goes through an automated check, in which Anthropic scans it for compliance with directory policy. The usual result is approval, after which the author takes the next step and publishes the listing. The label attached by this default path is Community, so the server is approved as a Community connector. Verified, the directory's other label, involves a separate review to which Anthropic may escalate some listings.